**`anthropic.tools.computer.BetaComputerConfirmContext` (Python)**

`BetaComputerConfirmContext` is what a Python `confirm` function receives in the Claude SDK's beta computer toolset. Its `member` is the tool's name, and `input.to_dict()` gives the call's input. Below, `ASK_FIRST`, `ask_user()`, the display helper `shown()` and the driver class `MyDesktop` are your own code.

```python
from anthropic.tools.computer import BetaComputerConfirmContext

ASK_FIRST = {"type", "key", "hold_key"}

def confirm(context: BetaComputerConfirmContext) -> bool:
    if context.member not in ASK_FIRST:
        return True
    detail = shown(context.input.to_dict())
    return ask_user(f'Allow the "{context.member}" tool with this input?\n{detail}')

desktop = MyDesktop(display, confirm=confirm)
```

Any tool missing from `ASK_FIRST` runs without a prompt, including one that you add later.